To build a review queue for a telecom's team leads, a developer planned two calls per row: one to learn who wants a bigger Claude Enterprise allowance, another to learn what that person has and has used. The second call is unnecessary.

In the Spend Limits API, each pending increase request carries the requester's `actor.user_id` and a live `spend_summary` with their current effective `amount` (the cap that applies now) and `period_to_date_spend`. That is enough to decide without a separate lookup. In the Python SDK:

```python
import anthropic

client = anthropic.Anthropic()

increase_requests = client.beta.organization.spend_limits.increase_requests.list(
    status=["pending"], limit=100
)

for increase_request in increase_requests:
    print(f"{increase_request.id}: {increase_request.status}")
```

Listing requires an Enterprise Admin API key with `read:spend_limits`. The API is for Claude Enterprise organizations and is unavailable to Claude Platform (Claude Console) organizations.